**I'm new to the Zoom Video SDK for iOS and just unzipped the package. I figured the changelog would be in there somewhere with the rest of the files. Am I just missing it?**

No, the changelog isn't in the package. According to the iOS versioning reference in the video-sdk skill of the Zoom plugin for Claude (in the anthropics/knowledge-work-plugins repository), changelog content is not bundled with the SDK package, which the reference records as `zoom-video-sdk-iOS-2.5.0.zip`. The changelog is hosted externally on the developer support portal, and the release details are found there. The reference lists this among its "Contradictions or drift to watch", so anyone checking what changed in a release has to look outside the download.